**Limiting Claude Code to the plan allocation only**

Making Claude Code draw on nothing beyond a Pro, Max, or Ultra plan's allocation takes two changes. One removes the API credit prompt that would otherwise appear at the limits: sign out and back in using plan credentials alone, leaving out any Claude Console credentials, with `claude auth logout` followed by `claude auth login`. The other addresses usage credits, the option for continuing after plan limits, which Claude Code can keep using while they are enabled. Those are switched off in Settings > Usage.